**`read_network` and `read_console`: what each line holds**

`read_network` lists a tab's network requests, one per line, giving method, URL, status, MIME type and timing. `read_console` lists the tab's console entries, one per line, covering log, warning and error lines. Both report only what has occurred since the last read, and your application gathers the data. They are members of the Claude API's browser use tool, disabled by default and switched on through `configs`:

```json
{
  "type": "browser_toolset_20260801",
  "configs": {
    "read_console": { "enabled": true },
    "read_network": { "enabled": true }
  }
}
```